Capital Group's plugin for Claude makes the firm's articles and charts available inside Claude. Capital Group describes this material as client-ready and names three uses for it: informing research, informing due diligence and informing conversations with clients. Only users with a Capital Group Capital Ideas Pro account can use the plugin.